**Somebody has to pay for the tokens in a truncated answer, right? I'm guessing it falls back to us as the app developer.**

It doesn't. Under linked billing in Claude Platform OAuth (beta), which bills Claude API requests to a customer's linked organization, a reply cut with `linked_organization_billing_unavailable` is charged to no one. You don't pay for it, and neither does the customer.

There is one exception: steps that the request had already finished. Suppose Claude completes a turn, runs a web search, and is then cut off while writing the answer. The customer pays for the completed turn before the search, and the unfinished reply is unbilled. A customer can therefore owe something for a request that ended in this error.